Priya Raman runs engineering at a company whose contract-review product is built on Claude. Her company wants to offer some customers zero data retention (ZDR) on Covered Models, and her plan is to keep one shared workspace and add an "eligible" flag in her own database.

A flag in her database isn't enough. A platform that offers ZDR on Covered Models to its eligible customers has to send those customers' traffic through a separate workspace, and those workspaces are set up in the Claude Console.

Priya also has to settle whether her company may make the offer at all. Offering ZDR on these models to customers is available only to eligible platforms, under terms agreed with Anthropic. The separate-workspace setup in the Console applies to Legacy ZDR.